Yesterday Tomasz, a freelance web developer, let Claude Code rework a checkout form and then closed the terminal. This morning he resumed the session and decided that the version from three prompts earlier was better.

He can still go back. Checkpoints, the restore points Claude Code creates at each prompt that starts a turn, are saved with the conversation, so a resumed session can return to them. Tomasz presses `Esc` twice or runs:

```
/rewind
```

He then restores the code, the conversation, or both to the earlier point. The same feature can instead summarize part of the conversation from a message he selects.

Rewinding has an exception for Bash commands. It doesn't undo a Bash command's changes to a file unless Claude had already edited that file with its file editing tools in this conversation.